Approving Reply.io messages from Claude is covered by two tools, `reply_approve_message` and `reply_bulk_approve_messages`. Knowledge bases have `reply_add_knowledge_base_source` and `reply_attach_knowledge_base_to_sequence`. Offers have `reply_attach_offer_to_sequence`, and playbooks have `reply_attach_playbook_to_sequence`. These six names appear in the tool list of Reply.io MCP for Claude, a plugin in the Claude marketplace that lets users run Reply.io outreach without opening the dashboard.